**What gets retained after one workspace leaves Legacy ZDR**

A Claude API organization on legacy zero data retention (Legacy ZDR) can have one workspace retain data while the rest stay on Legacy ZDR. Inside that workspace, retention reaches requests to any model, even though its purpose is access to Covered Models such as Claude Opus 5.6. The default workspace needs extra care: some apps let people sign in with a Claude Console account without picking a workspace, and their requests fall back there and are retained too. The control is the workspace's 30-day retention setting.